Phase 7 of `/plugin-dev:create-plugin`, the plugin creation workflow in Anthropic's plugin-dev plugin, opens with installation instructions. Claude is told to show the user how to test the new Claude Code plugin locally with this command:

```bash
cc --plugin-dir /path/to/plugin-name
```

As an alternative, the workflow says the plugin can be copied to `.claude-plugin/` for project testing.